A product manager is scoping an in-house Slack assistant. Her list for the engineers includes standing instructions and a way for the assistant to remember each channel's habits. The estimate comes back larger than she hoped.

The estimate is large because a Slack bot built on the Claude API has the tools and memory a team codes into it, so her engineers would write each piece. Claude Tag, Anthropic's hosted Slack app, has three customization features built in: custom instructions, channel memory, and routines. Channel memory covers the habits on her list. It is the set of instructions Claude keeps for one channel and reads in every session there, and a team member adds to it with a message:

```text
@Claude remember for this channel: reports go out as tables
```